People who have just been told that Claude is available at their organization need somewhere to continue learning about it. Claude Academy suggests that admins meet this need by including a course catalog with the announcement of the Claude launch. The catalog lists Anthropic's self-paced courses, which each team member can work through whenever their own schedule allows.